Parsing the last JSON value extracts a prompt-requested answer from a Claude Sonnet 5.5 reply. Reject any response whose `stop_reason` is `"max_tokens"`, then scan the contents of the `text` blocks. This plain Python function tries a parse at each `{` or `[` and jumps past every success, so nested values aren't counted:

```python
import json

def last_json(text):
    decoder, i, last = json.JSONDecoder(), 0, None
    while i < len(text):
        if text[i] in "{[":
            try:
                last, i = decoder.raw_decode(text, i)
                continue
            except ValueError:
                pass
        i += 1
    return last
```

Avoid slicing from the first `{` to the last `}`, which can also capture an earlier draft.